**A reviewer is checking a plugin bundle for the Claude directory**

While a person at Anthropic examines a plugin bundle's listing, nothing is waiting on the developer, and the outcome shows up on the plugin's own page in the developer portal. A developer whose version was held can see the category of the hold by reading the card below the status. The status displayed next to the plugin's name during this period is **In review**.